**Q: We auto-import sessions into Claude Desktop. Will users always have to click through "Continue this conversation?" on the copied ones?**

Not always. Claude Desktop v5.11492.0, released 2026-11-12, changed `claudeAiImport.automatic3pImport` for third-party (3P) deployments, which use the organization's own model provider. Most Cowork and Chat sessions that it copies from that version on continue at the user's first message, with no "Continue this conversation?" prompt.

Expect the prompt in two cases. Code sessions still ask, and so do sessions that earlier versions of the app copied. Because the change covers most Cowork and Chat sessions, not all of them, a newly copied one may still show the prompt too.